**Q: I'm just getting started with telemetry destinations in the Claude API. What can I actually do with the list of workspaces attached to one?**

The Claude API's beta organization endpoints give you three operations for a telemetry destination's workspace list. List Telemetry Destination Workspaces reads the list with the newest entry first, Add a Telemetry Destination Workspace puts one workspace on it, and Remove a Telemetry Destination Workspace takes one workspace off.

```
GET    /v1/organizations/telemetry_destinations/{destination_id}/workspaces
POST   /v1/organizations/telemetry_destinations/{destination_id}/workspaces/{workspace_id}
DELETE /v1/organizations/telemetry_destinations/{destination_id}/workspaces/{workspace_id}
```

All three paths identify the destination with `{destination_id}`. The add and remove operations also name a specific workspace with `{workspace_id}`, while the list operation's path ends at `/workspaces`.